**Worked example: sizing test cases and reps for a pass/fail eval**

A developer is about to hill-climb a Claude-powered app, improving it in rounds against a fixed eval in which each case passes or fails. She wants to know how precise her held-out test score will be.

For a binary pass rate, the half-width of the 95% confidence interval is roughly:

```
half_width ≈ 1 / sqrt(n · reps)
```

Here `n` is the number of test cases and `reps` is how many times each prompt is run.

- 25 cases at 2 reps: 1/sqrt(50), about ±14 points.
- 50 cases at 2 reps: 1/sqrt(100), about ±10 points.

Only the product appears in the formula, so test size and reps are two knobs on one dial. By the same arithmetic, 25 cases at 4 reps also comes to about ±10.

Reps help because model outputs differ from run to run. They are especially worthwhile on a small set or when the budget has room. She chooses 2 reps, so each case is recorded as "k of N reps passed", such as 1 of 2, in place of a single pass or fail.

There is a limit. Reps shrink only the noise they re-sample. If her runner builds a generated artifact once and reuses it in every rep, the variance from that build is unaffected.

Had her set been too small to split at all, she would score all cases every round, rely on reps, let the transcript analyzer read a few targeted failures, and label the scores directional.